**Which executables and MCP servers does a Claude Enterprise plugin ship?**

Executable names appear at the end of a plugin's content list in the Claude Enterprise Plugins API, under type `cli`. MCP servers come near the start as `mcp_server`, after `skill` entries, identified by manifest key. Between them sit `command`, `agent`, and `hook`, with hooks named by their event; names break ties within a type. No descriptive text accompanies CLIs, hooks, or MCP servers, whose `description` is always `null`. This list of `{"type", "name", "description"}` entries covers the served version and is the `components` field, itself `null` if not recorded.